**Worked example: a membership roster from Terraform**

An engineer wants a Terraform output that lists the people in an Anthropic organization along with their roles and join dates. The tool for this is `anthropic_organization_users`, a data source in the public beta Anthropic Terraform provider (GitHub repository anthropics/terraform-provider-anthropic). It returns the organization's users in a read-only attributes list named `items`.

```hcl
data "anthropic_organization_users" "all" {}

output "roster" {
  value = [
    for u in data.anthropic_organization_users.all.items : {
      name   = u.name
      role   = u.role
      joined = u.added_at
    }
  ]
}
```

**How many users are fetched.** The block leaves `max_items` unset, so all items are fetched. Writing `max_items = 0` would have the same effect. Had the engineer written `max_items = 10`, the data source would fetch no more than 10 items, because that argument sets the maximum.

**Which attributes are available.** The output uses three of the five attributes on each entry. The two left out are `email` and `id`, the user's email and ID. All five are read-only Strings, including `added_at`, which is an RFC 3339 datetime string for the moment the user joined the organization.

**What the role field can say.** `role` is the user's organization role, and it takes one of nine values: "admin", "billing", "claude_code_user", "developer", "managed", "membership_admin", "owner", "primary_owner" or "user". Logic that branches on `u.role` compares against these strings.

**A caution about the beta.** Anthropic states that the provider is beta pre-release software and that there may be breaking changes requiring updates to a configuration such as this one.